The idle event after a restart error tells you what happens to a thread's open scripts in Claude Managed Agents (beta) sessions with async tools. The error in question is an `exhausted` error from outside a model request, a `session.error` event whose `retry_status` has the type `exhausted`, that comes as the thread starts to run again. An idle event with `requires_action` means that the scripts stay open. One with `retries_exhausted` means that the server ends all of them when the thread next runs, including scripts that wait on you.